# Questions and Answers on `check` in clinical-note-extract

The clinical-note-extract skill, in the healthcare plugin of Anthropic's anthropics/healthcare repository, extracts structured data from clinical notes according to a schema. These questions concern the schema's optional `check` key.

**What does `check` look like?**
It is an object of the form `{kind, ...params}`, such as `{"kind": "date"}`. It describes how an extracted value should be validated once extraction is finished.

**Who runs it?**
The orchestrator does, in its validation pass, which picks the right logic by dispatching on `kind`. The worker subagent that reads the note sees the `check` but does not run it.

**Which kinds exist?**
At present there are five: `terminology`, `range`, `date`, `pattern` and `enum`.

**How do `pattern` and `enum` differ?**
A `pattern` check takes a `regex` and flags a value that fails to match it. An `enum` check takes `values` and flags any value missing from that list.

**Can candidate answers go in an `enum`?**
The skill warns against it whenever the worker shouldn't see them. The worker reads the whole schema, `check` included, so an enum of candidate codes placed in `check.values` is a leak. The skill's guidance is blunt: "Don't put the answer in `check`."

**What does supporting a new kind of validation involve?**
It takes a new branch in the validation pass. The worker's contract is unaffected, and so is `rules.md`, the rules file that workers follow.